Errors encountered and their true causes, confirmed API behaviors, node shapes and platform quirks are the kinds of lessons that AA Code CE gathers from a user's real Automation Anywhere work. AA Code CE is a name for the Automation Anywhere Code plugin in the Claude marketplace. Reviewing, recording and sharing those lessons is handled by its skill named `improve`.